**Q: Been sending full conversations ever since a `compaction` block caught an async call mid-run. What should my loop check before going back to a message thread?**

Check each later `compaction` block for two conditions, both required: the block has a summary, and no async tool call is running at it. A block that meets only one doesn't qualify, so requests keep going without `thread`, still carrying the `compact_20260112` edit (compaction at a token threshold).

Once a block passes both checks, start the next thread from that block alone, without the messages that came before it. That request is a create request with `"thread": {"type": "create"}` and the beta header `message-threads-2026-08-12`, which Messages API message threads need on every request. Declare the wait tool on it, because continue requests can't send `tools`.